**Telling the IDs in a deployment apart**

A deployment in the Claude Managed Agents beta refers to several resources, and in the Claude API's sample deployment each ID starts differently. A vault ID in `vault_ids` starts with `vlt_`, the `environment_id` value with `env_`, and the deployment's own `id` with `depl_`. The agent's ID starts with `agent_` and sits in a nested object beside a type and a version number, under the field named `agent`:

```json
{"id": "agent_011CZkYpogX7uDKUyvBTophP", "type": "agent", "version": 1}
```